A single query combined with a hash map lookup is the fix proposed for a function that was slowing down a user dashboard. The two faults it addresses are a nested loop with O(n²) (quadratic) complexity and a database call placed within the inner loop. This diagnosis is Claude's reply in an illustrative exchange that Anthropic uses to show Claude.ai at work in its October 6, 2025 article "Optimize code performance quickly."